# Decision guide: does this account count toward `seats` in Claude Approvals?

In a Claude Approvals policy, `seats` states how many people have to approve a pull request, and a `seats` set names who may fill those places. Work through the cases below.

**Did the account give an approval?** It can count if the account has write access and approved through a GitHub review or an `@claude approve` comment. The approval must sit on the latest commit, or on an earlier commit that still counts.

**Is the account the author?** When a person with write access opened the pull request, the author can count without approving, provided the `seats` set includes them. An author can satisfy `seats: 1` alone, but not on a pull request from a fork or an outside contributor. Who qualifies as that author depends on the kind of account:

| Author | When it can count without approving |
| :- | :- |
| Person, at the commit the pull request was opened with | They opened the pull request |
| Person, after a later push | They both wrote and pushed the latest commit |
| Person pushing from a cloud session | They opened the pull request, the cloud session made and signed the latest commit and pushed it with their github.com account, and no protected file changes |
| Bot | The set includes the bot, the bot opened the pull request, and the bot pushed the latest commit |
| Machine user | Under the same terms as a person |

A machine user is an agent that works under a user account other than `claude`. A protected file is one that controls how pull requests are reviewed, such as a policy file or `CODEOWNERS`. A machine user can be the one person that such a file needs, whereas pushing from a cloud session stops you from counting as author once the pull request changes one.